Suppose a user-level instructions file asks for tabs and the project's file asks for spaces. A Claude Agent SDK agent that loads both receives both, and nothing in the SDK decides which wins; Claude's own reading of the two determines the outcome. Adding "These project instructions override any conflicting user-level defaults" to the project file, the more specific of the two, makes the order explicit, and removing the contradiction works as well. The cause is that `CLAUDE.md` levels are additive and have no hard precedence rule between them.